# Timeline: a research group's first year on the Claude Team plan for scientists

The Claude Team plan for scientists is Anthropic's promotionally priced Claude Team subscription for verified research groups. Several of its rules depend on elapsed time, and they are set out here in order.

**Application.** The applicant tells Anthropic briefly what the research is about and confirms an institutional affiliation.

**Within 5-7 business days, in most cases.** Anthropic reviews most applications in this window. It emails the applicant on approval, and seats can be added right away.

**From sign-up.** The 12-month promotional period is counted from the date the group signs up. During it, Standard seats are free and Premium seats are $15 per month. Availability is limited and the pricing is not guaranteed, so the final price is confirmed after verification at sign up.

**After 90 days without activity.** A group that shows no activity for 90 days may be returned to standard Team pricing. Anthropic's stated reason is to let promotional seats go to active researchers. The group's admin receives an email before the change is made.

**Before the 12 months end.** Anthropic says it will notify admins ahead of renewal.

**After 12 months.** Seats renew at the then-current price for this plan, meaning whatever the plan costs at the time of renewal.

Both events that can change what a group pays, the 90-day inactivity rule and the 12-month renewal, come with advance notice to admins.